An electrician in Canada has one quote for a home loan from his own bank and no idea whether it is competitive. He also hasn't decided between a fixed rate and a variable one, so he wants to see both kinds from several lenders together.

The Ratehub Mortgage plugin in the Claude marketplace addresses both questions. According to its listing, the plugin finds the lowest fixed and variable mortgage rates in Canada from the Big Banks and top mortgage lenders. The listing also says that the rates it compares are real-time and that options can be compared side by side.

After adding the plugin to Claude, the electrician could start with a prompt that the listing suggests, "What is the best 5-year fixed rate from top 6 banks?", and then ask about variable rates to set beside it.